The google-analytics skill, included in the Google Analytics by Markifact plugin for Claude, is for working with Google Analytics 4 (GA4) through Markifact. Its description covers GA4 reports, funnels, real-time data and tracking audits. It also covers changes to key events, custom dimensions and metrics, audiences and data streams.